When Claude queries metrics, logs, or monitors from a Claude Tag channel, the requests go to Datadog's HTTP API. Two similar-sounding mechanisms are not what is at work here: the connection is neither an MCP server nor a member's personal connector from claude.ai. The component making these HTTP calls is the Datadog connector listed under Organization settings > Claude Tag > Claude's connectors.